A caller who sends something the Claude API doesn't support is better served by an actionable 400 error than by a request that quietly means something else. For that reason, code in the official C# SDK should pass the caller's input along as built, without hoisting, merging, reordering or dropping any part of it. Protocol translation in the platform adaptation handlers is not treated as rewriting: placing `model` in the URL, or `anthropic_version`/`anthropic_beta` in the body, is mapping. The rule comes from the CLAUDE.md file of anthropics/anthropic-sdk-csharp, under "Common mistakes".